**Q: I replaced the system prompt assembly in the Agent SDK workshop with my own code, and since then the main agent does everything itself and ignores its sub-agents. What did I lose?**

You likely lost the delegation suffix. In Anthropic's anthropics/agent-sdk-workshop repository, the model needs to be told to delegate to sub-agents, the helper agents that it can hand work to. The shared runner normally covers this by automatically adding a "you can delegate to these sub-agents" suffix to the system prompt. When you override the system prompt assembly, that suffix might be missing.

Check whether your assembled prompt still tells the model to delegate. You can also ask directly in your request, for example "Delegate the research to the researcher sub-agent."